**Q: Didn't Mercer Advisors and BlackRock both comment when Claude for Financial Advisors launched?**

A: Yes, Anthropic's Claude for Financial Advisors announcement carried statements from both. Mercer Advisors said: "Claude helps our teams to work seamlessly across clients' financial lives, while judgment and accountability stay with the advisor." BlackRock described its work with Anthropic as "an important step in our broader effort to bring BlackRock's portfolio intelligence and asset allocation expertise to more advisors to help them scale their business and build better portfolios." Mercer Advisors focused on how its teams work and who remains accountable, while BlackRock focused on reaching more advisors.